A developer making a recruiting tool uploads résumé PDFs so Claude can summarize them. He plans to discard his own copies and later power a "get the original" button from Anthropic's stored version. That design will not work. In the Claude Files API, only files created by the code execution tool or by skills can be downloaded. Files that you uploaded yourself cannot be.

His résumés arrive through `client.files.upload` in the Anthropic Python SDK, so they count as user-uploaded. Their IDs serve as references in Messages API content blocks, but `client.files.download` is not a way to get them back. The app should keep the originals in its own storage and reserve `client.files.download(file_id)` for files that code execution or skills produced. The `client.files` methods need SDK 0.124.0 or later and no beta header, and the Files API is absent from Amazon Bedrock and Google Vertex AI.